For captions, a user might tell Claude, "Transcribe this video and add in captions." For a single clip on one topic, the suggested wording is "Find where they discuss pricing in this video and combine those moments into one clip." For visual analysis it is "Break down this video shot by shot: framing, on-screen text, and pacing." All three examples appear under "Try asking" on the VideoDB connector's marketplace listing.